Schedule a quiet period ahead of the 0.20.0 upgrade if your self-hosted Claude Managed Agents servers reach their database through a PgBouncer in transaction mode, whether your own or the one built into Azure. You will use that time to move to session mode or a direct connection, a change that can make requests fail while it happens. The move is needed because of a version conflict: PgBouncer 1.26 or later can stall the old release, yet anything older puts 0.20.0 at risk of ending agents' sessions permanently.